Composability is the property Anthropic credits to keeping connectivity and expertise apart, with Model Context Protocol (MCP) servers providing Claude's access to external systems and skills providing the workflow logic. In its December 19, 2025 article on skills and MCP servers, Anthropic says a single skill can orchestrate multiple MCP servers, while a single MCP server can support dozens of different skills. When a new connection is added, existing skills can incorporate it, and when a skill is refined, it works across all connected tools.